A truncated preview plus a file path is what the model receives when a tool result in Claude Managed Agents is very large. Nothing is lost, since the complete output is saved in a sandbox file that the model can read. The trigger is size: more than 100k characters, roughly 25k tokens, coming from an MCP tool or from `agent_toolset`. Claude Managed Agents performs the spill to a file automatically.